**How to turn on contribution metrics (beta) for Claude Code**

Contribution metrics extend Claude Code usage analytics by connecting to your organization's GitHub account and tracking code shipping activity with and without Claude Code. The feature is in public beta for Team and Enterprise organizations and needs GitHub Cloud. It isn't offered to Claude Console users or to organizations with zero data retention (ZDR) enabled for Claude Code.

**Steps**

1. Install the Claude GitHub App (github.com/apps/claude) on your organization's GitHub account.
2. Log in with an Owner or Primary Owner account.
3. Open Organization settings > Claude Code at claude.ai/admin-settings/claude-code.
4. Enable the Claude Code analytics feature if it isn't on yet.
5. Toggle on **GitHub analytics**.
6. Select the GitHub organization or organizations to include in the comparison.

**What happens next**

Metrics start populating automatically once setup is complete. Allow up to 24 hours for data to show up, since the dashboard currently processes data once a day.

**What you will see**

Three metrics appear in the Claude Code analytics dashboard:

- *Pull requests merged* counts merged pull requests with and without Claude Code assistance, for the organization and for each user.
- *Lines of code committed* counts committed lines with and without Claude Code assistance, again at both organization and user level.
- *Pull requests opened per user* shows individual pull request activity across the team.

The dashboard collects this data by correlating Claude Code session activity with GitHub commits and pull requests.